Events that happen in a Claude Managed Agents session before its event stream is open are not delivered on that stream. An application that sends a user message and only then starts streaming misses whatever occurred in between. Reversing the order avoids the gap: with the Ruby SDK (beta namespace), open the stream, send the message, then read. This ordering is called stream-first.

```ruby
stream = client.beta.sessions.events.stream_events(session.id)
client.beta.sessions.events.send_(
  session.id,
  events: [{type: "user.message", content: [{type: "text", text: "Review the auth module"}]}]
)
stream.each { |event| puts event.type }
```